**Q: I denied `Read(.env)` in Claude Code, so nothing in a session can open that file, mods included. Correct?**

No, a mod can still reach it. A mod is a plugin that runs code inside Claude Code with the user's permissions, and its own `$.fs` calls (files) and `$.process` calls (programs) can skip permission rules and `PreToolUse` hooks. With `Read(.env)` denied, a mod can read the file with `$.fs.read`, or start a program that reads it. An administrator has two ways to limit a user's mod: keep it from loading with the `allowManagedModsOnly` option in managed settings, or handle its calls in a policy mod, an organization's own mod that watches or refuses what other mods do.